**Q: What did Anthropic add to Claude Managed Agents in May 2026?**

A: On May 19, 2026, Anthropic launched dreaming in Claude Managed Agents as a research preview. Dreaming extends memory by reviewing past sessions to find patterns and help agents self-improve. The same announcement made three other features available to developers building with Managed Agents: outcomes, multiagent orchestration, and webhooks. Outcomes has an agent work toward a rubric that describes success. Multiagent orchestration lets a lead agent delegate pieces of a job to specialist agents. A webhook can notify the developer when an agent working toward an outcome is done. Anthropic said that together these updates make agents more capable at handling complex tasks with minimal steering.